**Q: How many charts go in an earnings update, and how are they labeled? Using Anthropic's earnings-reviewer plugin.**

The plugin's earnings-analysis skill, in the GitHub repository anthropics/financial-services, has a format checklist that calls for 8-12 charts embedded throughout the document. Every chart gets a caption above it in the form "Figure X - [Title]" and a line below it in the form "Source: [Source]". Charts should focus on quarterly trends, highlight changes such as beats, misses and revisions, and use professional styling. The skill's best-practices guide describes quarterly progression charts as the most valuable kind.